Hana, a platform engineer at a logistics company, approved an in-house Node tool for Claude Code by its start command. Later she noticed that two engineers run it with different environment variables, and both copies load. She had expected the approval to cover those settings as well.

It doesn't. A `serverCommand` entry in Claude Code's `allowedMcpServers` or `deniedMcpServers` list is compared only with an MCP server's command and arguments, never with its `env` block. Her entry

```json
{ "serverCommand": ["node", "server.js"] }
```

matches any server started with that command, whatever `env` values come with it. That matters because some environment variables change what `node` loads at startup. To decide the `env` values herself, Hana should define the server in `managed-mcp.json`, the administrator file for deploying a fixed set of servers, instead of only allowlisting a command that users configure.